**Briefing: how review findings change the loop in Anthropic's code migrations**

The core insight stated in Anthropic's July 16, 2026 article on migrating code with Claude Code is that "you don’t fix the code. You fix the process (loop) that produced the code." Review appears at several steps of its six-step process.

*Writing the rules.* For the Bun port from Zig to Rust, Jarred Sumner formed a policy for every area of ambiguity through conversation with Claude, which produced the rulebook that translation agents follow. He added eight subagents built to review for 8 categories of common failure modes, drawn from his own intuition.

*Testing the rules.* In step 2, a mini-migration described as a "shakedown cruise," Sumner had three files translated with the rulebook and three translated "like a senior Rust engineer," each set by its own agent. A third agent derived new rules from the diff. This exposed two critical issues ahead of the fan-out to all 1,448 files. The method suits only structure-preserving migrations; a redesign instead has adversarial reviewers attack the design document, followed by a disposable end-to-end run. The translations are thrown out either way, since refined rules are the goal.

*Translating.* Step 3 puts two adversarial reviewers, in separate contexts, over the implementers' work, with a third agent handling disagreements. A mistake that recurs across files earns one new rulebook sentence and a regenerated batch, never a hand patch.

*Compiling.* Sumner's orchestrator script ran the compiler once over the whole workspace, and "fixer agents" handled the errors in parallel with adversarial review before each rebuild. Reading the error list helps reveal systemic issues. When fixing cyclic imports that Zig's lazy compilation tolerated surfaced thousands of Rust module errors, he encoded logic to classify each dependency for deletion, moving, or a restructured boundary.